The "implementation-notes.md" file (or an .html version) is a temporary record that Anthropic's Thariq Shihipar asks Claude Code to keep while it implements a plan. It tracks the decisions the agent makes, so that he and Claude can learn for their next attempt. In his July 6, 2026 field guide to Claude Fable 5, Shihipar argues that unknown unknowns, meaning things he has not considered at all, lurk however much planning is done, and that an edge case in the code may push the agent onto a different tack.